**Q: Why does `/ip-legal:clearance` stop and ask me to confirm a list of word families?**

That prompt is the adjacent families sweep, which the trademark skill in Anthropic's claude-for-legal repository requires before concluding. Adjacent families are groups of words that a competitor would plausibly choose when the direct mark is unavailable. Claude is instructed to identify 3–5 of them, show them in a block in the Similar Marks section, and ask you to confirm the list or add to it.

The skill's reasoning appears in the prompt itself: "A clearance that only checks exact and near-exact matches misses the marks a competitor adopted because yours was taken. Confirm this list is complete for the category before I continue."